**Before and After Claude at Aura Intelligence**

Aura Intelligence analyzes workforce data for consulting firms, private equity firms and hedge funds. The table compares its work before and after it adopted Claude in Amazon Bedrock, as reported in Anthropic's case study of the company.

| Area | Before | With Claude in Amazon Bedrock |
|---|---|---|
| Method for categorizing job titles | Basic manual lookups and fuzzy matching | Classification across industries with context preserved |
| Time for title classification | 2-3 months | A 30-minute automated process |
| Staffing of the machine learning (ML) pipeline | Multiple specialists | A single engineer can manage the entire process |
| Fine-tuning effort | Four to five engineering sprints | Those sprints were eliminated |

The first row concerns industry context, which the manual method could not capture. The title Vice President, for instance, typically marks a mid-level role in banking but indicates senior leadership in tech.

Quality assurance changed as well. The case study says the solution enabled automated QA processes, with AI-powered pipelines keeping accuracy consistent at scale.

Title classification is one of six jobs that Aura's solution handles. The other five are automated report generation, anomaly detection in workforce trends, sentiment analysis of company reviews, multilingual data processing and translation, and real-time analysis of hiring and exit patterns.